**The `2026-10-21` value in a spend limit increase requests call**

The date `2026-10-21` appears in the example call for the Claude API's List Spend Limit Increase Requests endpoint, where it is sent as a string in an HTTP header. A caller of `GET /v1/organizations/spend_limit_increase_requests` may include that header or leave it out, since it is not required there. The header holding the date is named `anthropic-version`.

```
anthropic-version: 2026-10-21
```